"Can you make this post more casual?" asks a social media coordinator at a bakery chain, worried that a looser version will stop sounding like the company. The brand-voice-enforcement skill in Tribe AI's Brand Voice plugin for Claude Cowork addresses this request directly, and it lists confusing voice with tone as a common mistake.

Voice is who the brand is: its personality, values and identity. Tone is how the brand speaks in a given moment, along the dimensions of formality, energy and technical depth. When a user asks for "casual" content, the skill tells Claude to adjust tone, with lower formality and higher energy, and to leave voice unchanged, because the brand's personality stays the same. Low formality brings casual language and contractions, and high energy brings active verbs and short sentences. The character behind the post is kept.